**Apart from the search and contract tools, does the InfoTrack plugin for Claude list anything for handling tasks?**

It does. Three task tools appear on InfoTrack's Claude marketplace listing, named for listing tasks, getting a task and cancelling a task. A fourth tool, `clear_client_reference`, is listed along with them but belongs to none of the prefixed groups.

```
list_tasks
get_task
cancel_task
clear_client_reference
```

None of these four names has a double-underscore prefix such as `asic_mcp__`, `contract_prep__` or `contract_review__`, which most of the InfoTrack plugin's other tools carry. Only `list_tasks` uses the plural "tasks".